**Missing search hits versus a failed fetch**

Search results can look thinner than expected when a domain list is in force, because `web_search` in a Claude Managed Agents session drops any result that its list does not permit. Fetching gives a more visible signal. If the agent asks `web_fetch` for a page that its `allowed_domains` or `blocked_domains` list excludes, the call comes back to the agent as an error. Under the `managed-agents-2026-04-01` beta header, that refusal appears as an `agent.tool_result` event flagged `is_error: true`, with content that names the code `url_not_allowed`.